Product titles on a furniture catalog have a length cap, so a Java developer puts a `maxLength` rule in the schema for Claude's replies. A colleague promises that the SDK will quietly tidy the rule away. The schema gets rejected.

The colleague was describing how most Claude SDK helpers treat structured outputs, the feature that makes a response follow a JSON schema. Those helpers transform the schema: they remove unsupported constraints such as `minimum` or `maxLength` and note them in the field's description.

Java is the exception. The Claude Java SDK performs no schema transformation, and its local schema validation, which runs in `outputConfig(Class<T>)` without sending a request, rejects unsupported constraints. The catalog developer therefore has to keep `maxLength` out of the schema derived from the class, since the Java SDK won't rewrite it.